**The Create User Profile 200 response**

Create User Profile, the Claude API endpoint that registers a platform's end customer, answers a successful call with status 200 and an object whose `type` is `"user_profile"`. Its other fields are `id`, `access_type`, `created_at`, `updated_at`, `enforcement_actions`, `enforcement_status`, `external_user_details`, `metadata`, `name` and `programs`. That shape applies when no user-profiles beta header is sent. Under `user-profiles-2026-09-04` and earlier beta headers, `trust_grants` is served instead of `programs`, and under `user-profiles-2026-03-24` and `user-profiles-2026-08-18`, `external_user_details` is absent.